A verification skill in Claude Code, the packaged procedure that checks Claude's finished changes, does not treat passing tests as sufficient. A test can be quietly loosened until it passes no matter what the code does, and a green result then says little about the change. For that reason the skill also reads the diff and confirms that the tests themselves were not weakened.